**Q: Our company built a plugin for the sales team. How do I control from code which people in our Claude Enterprise org can use it?**

Use installation settings in the Plugins API. An installation setting determines who can use an organization-owned plugin, and it can apply to the whole organization or to a single group. Three endpoints manage these settings:

- `GET /v1/organizations/plugins/{plugin_id}/installation_settings` reads the current settings.
- `POST /v1/organizations/plugins/{plugin_id}/installation_settings/{target}` sets one, for the organization or for one group.
- `DELETE /v1/organizations/plugins/{plugin_id}/installation_settings/{target}` removes either kind of setting.

Authenticate with an Enterprise Admin API key. Reading accepts the `read:plugins` scope, while setting and removing accept `write:plugins`.